**Retiring your own loop: calls for the CLI, HTTP and Python**

Retiring a loop you wrote yourself takes two operations on Claude Managed Agents (beta): start a session, then read the events it streams back. From a terminal, the CLI commands are `ant beta:sessions create` and `ant beta:sessions:events stream`. With curl, send `POST /v1/sessions`, followed by `GET /v1/sessions/{session_id}/events/stream`. Python code does the same work through `client.beta.sessions.create()` for the first operation and `client.beta.sessions.events.stream()` for the second.